**How to ask Claude for email help with Superhuman Mail**

The Superhuman Mail plugin, which its Claude marketplace listing describes as "The best email & calendar assistant for Gmail & Outlook," is used through plain-language requests. The listing says the plugin supports workflows that span Gmail, Outlook and Google Calendar, and that several Gmail and Outlook accounts can be managed from Claude. It offers six sample prompts, one for each kind of task.

1. To summarize emails, ask for a recurring digest: "every morning, summarize all tech newsletters I received this week".

2. To get a draft in your own voice and tone, describe the message: "draft an email introducing myself to the new team".

3. To send mail from Claude, name the message, the recipient and the note: "forward the last invoice to finance@acme.co and say it’s approved".

4. To check read statuses, ask about a specific email: "who hasn’t opened the exec dinner invite yet?"

5. To prepare for your day, ask about what is coming up: "what do I need to prepare for tomorrow's meetings?"

6. To manage multiple accounts, give the address to add: "add maya@acme.xyz to Superhuman Mail".

None of these prompts names a tool or uses special syntax. Each states the desired result in an ordinary sentence, and the details that matter, such as the time of day, the recipient or the email address, are written directly into the request.